`harness-review` is the stage 4 skill in Harness Loop by Thinh Le, a Claude marketplace plugin that defines a five-stage process for AI coding agents. Its place is after implementation and before verification. The skill reads the change set for correctness, contract fidelity, duplication and convention drift, then reports its findings and triages them.